**Binding a reply before the result arrives**

An interface that shows Claude Code's answer next to the user's message doesn't have to wait for the turn to finish. In the TypeScript Agent SDK, v0.3.246 or later, the earliest reply of the turn already identifies the message it answers. Check the first assistant message and, if `includePartialMessages` is on, the first stream event with an `event.type` other than `ping`. The value sits in `user_message_uuid`. On releases older than v0.3.269, a session using `includePartialMessages` got it on that stream event alone, falling back to the first assistant message if nothing streamed.